**Q: To stop Anthropic's reviewers from looking at safety findings, I believe we have to host the storage ourselves. Right?**

Not on Claude Platform used directly. Two offerings exist there, and only one involves your storage:

- **Enterprise Data Controls** (beta) lets you turn off Anthropic Human Review, the review of automated safety monitoring findings by Anthropic's team, while your data stays on Anthropic-managed storage.
- **Enterprise Frontier Safeguards (EFS)** lets you bring your own storage and do the review yourself.

An eligible enterprise organization gets both by accepting the terms on the Programs page in the Claude Console (platform.claude.com/settings/programs).

Cloud platforms differ. On Claude Platform on AWS and Claude Models on Google Cloud (Anthropic managed), EFS is the only route to turning Anthropic Human Review off.